# Code review: a shell script that lists Claude Compliance API local sessions

**Submitted code**

```bash
curl https://api.anthropic.com/v1/compliance/apps/sessions/local \
    -H 'Authorization: Bearer $ANTHROPIC_COMPLIANCE_API_KEY' \
  | jq '.data[] | {id, email_address, product_surface}'
```

The script calls List local sessions in the Claude Compliance API and prints a short summary of each session. It needs three changes.

**1. The key is never sent.** Passing the compliance API key as an `Authorization: Bearer` header from `ANTHROPIC_COMPLIANCE_API_KEY` is the right pattern, but single quotes stop the shell from expanding the variable. The literal variable name goes out in place of the key. Use double quotes for this header.

**2. The version header is missing.** `anthropic-version` is not marked optional for this endpoint. Add `anthropic-version: 2026-10-21`; single quotes are fine there, because the value has no variable in it.

**3. `email_address` is read at the wrong level.** A session object has `type` (`"compliance_local_session"`), `id`, `organization_uuid`, `workspace_id`, `product_surface`, `created_at` and `updated_at` at its top level, among other fields. The email is inside the `user` object, next to `user.id`. The email can be null, for instance after an account is deleted, so print `user.id` too, which is always populated.

**Revised code**

```bash
curl https://api.anthropic.com/v1/compliance/apps/sessions/local \
    -H 'anthropic-version: 2026-10-21' \
    -H "Authorization: Bearer $ANTHROPIC_COMPLIANCE_API_KEY" \
  | jq '.data[] | {id, user_id: .user.id, email: .user.email_address, product_surface}'
```